**Our on-call engineer filed an outage ticket because adding a repository to a Claude Tag Bundle has returned 503 all week. Is the service down?**

Possibly not. In the Claude Tag API (beta, Claude Enterprise only), an organization that stores its data outside the US gets `503` on every try when a request adds to a Bundle, so a persistent `503` can reflect a restriction on your organization. Requests that only remove are allowed in that case. A related signal is `403` `remote_sessions_not_enabled` on an add, which points to an organization that isn't enabled to run Claude's sessions in the cloud. Ask your Anthropic account team to confirm what your organization can change.